**Which claude.ai project accounts for the spend?**

Answering that question calls for usage and cost figures split per project, or grouped by the tags placed on projects. Claude Enterprise organizations with access to project tags gained both views in a beta announced on December 10, 2026. The reports come from the Usage and Cost Analytics API.